**Block the request** stops inference when your AI security server can't deliver a verdict, but in Inference hooks (Claude Enterprise) it has no hold on unsampled traffic. Requests and files outside **Requests inspected (%)** proceed without inspection under that mode too. A value of 100 inspects everything, and 0 turns inspection off. Each request rolls once for its whole conversation turn, so one conversation can have some turns inspected and others not.